Kenji teaches a high school design class and is preparing a handout on software his students might try. Before he mentions the option of making 3D models by chatting with Claude, he wants to know which specific actions it adds, so he can list them accurately.

The Trimble SketchUp connector for Claude, which creates and iterates 3D models for use in SketchUp, provides three tools, meaning named operations the connector makes available. The Claude marketplace listing names them as follows:

```
build_model
get_docs
save_model
```

Kenji can put those three names on his handout exactly as written. The listing presents them under its Tools heading, below its description of how users ask Claude for a SketchUp model from text prompts, images or other inputs.